**`cancel` takes the batch id (Message Batches API, Rust)**

`batches.cancel` stops a Message Batch, a group of requests submitted together to the Claude API, once it is no longer wanted. In the Anthropic Rust SDK it receives a reference to the batch's id and is awaited like the other batch calls. The id is the `id` field of the batch that `batches.create` returned.

```rust
let batches = client.messages().batches();
let batch = batches.create(requests).await?;
// later, when the work is no longer wanted
batches.cancel(&batch.id).await?;
```